The skills directory at claude.ai/customize/skills is where you browse for a skill that isn't yet in your Claude skills list. A skill is a package of instructions, scripts, and resources that Claude loads for a task, and selecting Add on one installs it. Install only from trusted sources. Skills installed from the directory are view-only: you can use them but can't edit their contents. To change how one works, check whether its menu shows Download. If it does, download a copy, modify it, and upload it as your own.